Personal Finance links your financial accounts to Claude so that you can ask about them on its page or in a regular chat; it is in beta on Pro, Max and Ultra plans in the US. The linked accounts don't reach every part of Claude. Scheduled tasks, Cowork tasks and Claude Code can't use them. Projects are a less certain case: Claude may not be able to use your linked accounts in a project.